Wanting every session of his car-rental booking bot to begin with a picture of the page, a developer forces that call with a `tool_choice` of type `tool` naming `screenshot`. The Claude API returns an `invalid_request_error`.

The bot declares `browser_toolset_20260801`, a client toolset: one entry of Anthropic-defined member tools that his application runs. A `tool_choice` of type `tool` can't name the toolset or any member, so he has to use `auto`, `any` or `none`.

Three other settings on a toolset entry draw the same error:

- `strict: true`
- `input_examples`
- a code execution caller in `allowed_callers`, since toolsets don't support programmatic tool calling and accept only `["direct"]`

These restrictions apply equally to `computer_toolset_20260801`. The optional fields that a toolset entry does accept are `configs`, `cache_control` and `allowed_callers`.